**The file-copying container in Kubernetes sandbox pods (self-hosted Claude Managed Agents)**

The file-copying container is an extra container that a self-hosted Claude Managed Agents deployment needs in every sandbox pod when its sandboxes run on Kubernetes. A sandbox is where an agent works on a session's files, and this container copies files into it and out of it for the Files API, which is in preview on self-hosted servers. Each pod that carries the container has its limits raised by 0.5 CPU and 128 MiB of memory.